An analyst at a retail chain wants to run a small Python script that has Claude tag customer reviews. His organization role on Claude Platform is user, and he assumes he must borrow a colleague's secret to get started.

He may be able to create his own Developer API key. Someone with the organization user role can do so in a workspace where they are a Workspace Developer, Workspace Limited Developer, or Workspace Admin. In the Claude Console:

1. On the API keys page (`platform.claude.com/keys/api-keys`), click **Create key**.
2. If the dialog first offers other ways to connect, click **Somewhere else**.
3. Set **Scope** to that workspace.

With the key stored in the `ANTHROPIC_API_KEY` environment variable, the Python SDK picks it up:

```python
client = Anthropic()  # reads ANTHROPIC_API_KEY
```